Source search is the second step of the `/fact-check` command in the research agent of Anthropic's claude-agent-sdk-demos repository. For each factual component of the claim, the prompt tells Claude to find primary sources, which it describes as official data and academic papers, and secondary sources, described as reputable journalism. A third instruction directs Claude to look for counter-evidence.